A retention window of as long as 30 days applies to the artifacts and outputs produced when Claude runs code in a sandbox container on Claude Platform. That window is incompatible with zero data retention, usually shortened to ZDR. Any feature layered on these code execution containers inherits the question, and programmatic tool calling is one such feature: since Claude's tool-calling script lives in a code execution container, programmatic tool calling is listed as not ZDR eligible.